**We put our parent Purview label on the Inference hooks blocklist. Why do files with its sublabels still get allowed?**

A file names only the label that was actually applied to it. If someone applied a sublabel, that sublabel is what your AI security server sees, so the blocklist needs the GUID of every sublabel as well.

Here is how matching works for beta file checks in Claude Enterprise Inference hooks. When a file frame (the verdict request for an upload) has `sensitivity_labels.type` set to `found`, its `labels` list contains the Microsoft Purview labels that Anthropic found, with a maximum of 16. Check each entry's `label_id` against the GUIDs that your rule blocks, and return deny when one matches. Microsoft's guide "Create and configure sensitivity labels and their policies" explains how to list your labels.